**Slow tools and approvals stall my Managed Agents event loop**

*I'm new to this. One of my custom tools takes ages, and a human approving a call takes even longer. While I wait, my Rust program shows no new events from the Claude Managed Agents session. What should I change?*

Take the slow work out of the loop and hand it to `tokio::spawn`. That applies both to custom tools, which your own code runs, and to approvals, where you allow or deny a call that has paused for you. The loop then returns to `stream.try_next()` and goes on reading the session's SSE (server-sent events) stream, opened with `client.beta().sessions().events().stream(&session.id)` in the beta API, while the spawned task runs. If the slow code blocks, use `spawn_blocking` for it.